CTCAE v5.0, the Common Terminology Criteria for Adverse Events, is the severity grading system used in Anthropic's clinical-trial-protocol skill. Grade 1 is mild: asymptomatic or mild, with no intervention. Grade 2 is moderate, with minimal intervention indicated and instrumental activities of daily living (ADL) limited. Grade 3 is severe, meaning medically significant, involving hospitalization or disabling, and limiting self-care ADL. Grade 4 is life-threatening, with urgent intervention indicated. Grade 5 is death related to the adverse event.